"It's only on my machine" is how the sole developer at a coffee roastery justifies the API key typed directly into a Java class. The class belongs to a small tool in which an AI agent writes tasting notes for new batches, and she runs it locally while experimenting.

For the Anthropic Java SDK, local development is exactly the case where environment-based credentials are preferred, and hardcoding a key is discouraged. The preferred form is the default client constructor:

```java
import com.anthropic.client.okhttp.AnthropicOkHttpClient;

var client = AnthropicOkHttpClient.fromEnv();
```

She removes the literal from the class and gives the program a credential from outside: `ANTHROPIC_API_KEY`, `ANTHROPIC_AUTH_TOKEN`, or a login profile from the Anthropic CLI command `ant auth login`. Her Claude Managed Agents calls under `client.beta()` then run on that client, and the Java file holds no secret.